Your client may need to know that a tool request came from a script Claude is executing, and which run issued it. The Claude API reports this in the `caller` field of the `tool_use` block. When programmatic tool calling (tool calls made from Claude's code under code execution version `code_execution_20260120` or newer) pauses for a tool such as `query_database`, that block arrives alongside a `container` ID, and the response's `stop_reason` is `"tool_use"`. The script stays unfinished until your application sends the result back.